A hyphen or underscore in a tool name, as in `my-tool-name` or `my_tool_name`, needs no special handling when an MCP (Model Context Protocol) client copies the name into a standard HTTP header. Neither does a resource URI such as `file:///path/to/file%20name.txt` or `https://example.com/resource?id=123`. The client transmits each unchanged, and the server takes it. These expectations are test cases in SEP-2243, HTTP Header Standardization for Streamable HTTP Transport, which was created on 2026-02-04 and is kept as a Final record without later protocol changes.